**Decision guide: reading the skew from the Claude for Manufacturing offset self-check**

In the onboarding skill of the Claude for Manufacturing plugin, the offset self-check compares the timestamps of one event as two systems recorded it, after both are converted to a single zone. The difference is the skew. The skill's `time-config.md` file assigns a meaning and an action to each outcome.

**Was there a shared event to test with?** If not, the configuration is declared but untested. Record it as unverified and add it to the gaps list.

**Is the skew zero, or no larger than the systems' recording granularity?** The declared configuration is consistent with the data. Record it as checked, together with the date.

**Is the skew a whole number of hours?** Two readings are possible.
- If the offset matches a daylight saving time (DST) transition, one system is either recording standard time year-round or converting inconsistently. Record the skew and flag it. This problem comes back twice a year.
- Otherwise, a timezone declaration is wrong, or a naive data source was given the wrong zone. "Naive" describes bare local timestamps with no offset or zone suffix. Return to the interview's Part 1 clock questions for the system in question.

**Is the skew measured in minutes rather than hours?** That pattern indicates genuine clock drift on a machine or server. The file treats it as a real finding, and the action is to report it to the plant's IT.